A medicinal chemist has a long list of genetic associations from collaborators and is frustrated by how slowly each one turns into something worth testing at the bench. She looks for how other labs shorten that path. Professor Joseph Powell of the Garvan Institute said his team was using Claude, Anthropic's AI model, at exactly those stages: taking the team's genetic findings, identifying and informing experiments, and designing new treatments for the targets it had discovered. His targets came from single-cell genomic analysis of tens of thousands of people. Powell described the result as "a dramatic speed-up in the time it takes to go from a genetic signal to a potential therapy." The phrase "potential therapy" matters to the chemist, since Powell was describing candidate treatments being designed.